**Q: Every time I need to answer something simple, I've got a notebook entry open, a results table open, a registry record open, and half of it lives in another project. Would Claude with Benchling just hand me a pile of separate hits to sort through again?**

It gives you a single answer. The Benchling integration for Claude draws on the different data types in Benchling, including experimental results, study data, notebook content and structured records like registry items, and merges them into a unified response. The purpose is to spare scientists the manual work of stitching information together across entries or projects. The summary links back to the source experiments, notebooks and records, and it only includes data your Benchling permissions allow you to see.